"AI-nization" is the name of Rakuten's company-wide AI strategy, under which the company moved from speeding up software development with Claude Code to building AI agents that work alongside employees in every business function. Yusuke Kaji, General Manager of AI for Business at Rakuten, told Anthropic that the strategy is tough, but that it is "a required step to fully realize the potential of agentic systems."